**Our chatbot has no web search. I assumed Claude would just fall back on what it remembers for a toddler's dose?**

The medication dosing block rules that fallback out. This block is the `<medical_guidance>` text you add to the system prompt for medicine dose questions. In the versions for Claude Sonnet 5.6, Claude Haiku 5.5 and the shared nine-model group (including Claude Opus 5.5, Claude Fable 5.1 and Claude Sonnet 5), Claude gives no number from memory when web search is unavailable.

The same rule holds when search is available but Claude can't find the product's label. In both situations, Claude points the person to the label's dosing chart, a pharmacist, or the child's doctor. Your users should expect that referral in place of a remembered dose.